Vertex AI lets Claude requests carry a user profile ID, which attributes a request to one end customer, but it has no endpoints for creating profiles. Create them in a Claude API organization or in an organization on Claude Platform on AWS; both work for Vertex AI traffic. Link your Google Cloud project to the chosen organization before the first ID is sent. Once requests are flowing, a successful Vertex AI response doesn't confirm that the ID matches a profile.